**Do I have to pass my API key when creating the Anthropic Python client?**

*I'm new to this and working through the Claude Cookbook guide on Contextual Retrieval. It passes `api_key` to the client explicitly. If I leave that line out, will authentication fail?*

It won't, provided the `ANTHROPIC_API_KEY` environment variable is set. The guide, published September 13, 2024, creates the client for the Anthropic Python SDK like this:

```python
import os
import anthropic

client = anthropic.Anthropic(
    # This is the default and can be omitted
    api_key=os.getenv("ANTHROPIC_API_KEY"),
)
```

Reading the key from `ANTHROPIC_API_KEY` is what the client does by default, so the explicit argument only spells out existing behavior. This shorter version is equivalent:

```python
client = anthropic.Anthropic()
```

In that guide, the client is the one used to generate contextual descriptions for document chunks.